**Opening a link in the conversation by keyboard**

A link in a Claude Code conversation can be opened from the keyboard on v2.1.348 or later with fullscreen rendering enabled. Make sure the prompt is empty and nothing is selected, then press Shift+Left to bring up a cursor in the conversation. Steer it onto the link with the arrow keys and press Ctrl+]. Holding Shift while pressing arrows selects text instead. In the `Scroll` context, the cursor comes from `selection:extendLeft` and the link opens through `selection:openLink`.